Halfway through adding Claude-generated example sentences to a flashcard app for Portuguese learners, the developer considers writing up notes on the Claude API so Claude Code has something to consult. Next on the list is a PowerPoint deck for a school pilot.

The notes may be unnecessary. Claude Code ships with built-in commands and Agent Skills, which are packages of instructions Claude loads when relevant, and the open-source Claude API skill comes bundled with it. The full list of what ships is at https://code.claude.com/docs/en/commands.

The deck is a different case. Anthropic's pre-built document Skills for PowerPoint, Excel, Word and PDF are not available in Claude Code. They are supported on claude.ai, where they need no setup, and on the Claude API, where `pptx` is the `skill_id` for PowerPoint and the code execution tool is required.